Headless Linux machines running a Zoom Video SDK for Linux bot are handled with virtual audio in the video-sdk/linux skill of the Zoom plugin (anthropics/knowledge-work-plugins). The setup happens while the `ZoomVideoSDKSessionContext` is being filled, ahead of `joinSession`: an object is created with `new`, and its pointer goes into the context's `virtualAudioSpeaker` field. The type of that object is `ZoomVideoSDKVirtualAudioSpeaker`.

```cpp
ZoomVideoSDKSessionContext session_context;
ZoomVideoSDKVirtualAudioSpeaker* vSpeaker = new ZoomVideoSDKVirtualAudioSpeaker();
session_context.virtualAudioSpeaker = vSpeaker;
```